Before a batch of pre-generated LP capital-account statements is distributed, their balances, allocations and fees can be tied out against the fund NAV pack, with discrepancies flagged. The Claude marketplace listing for the Statement Auditor plugin recommends this batch audit as the final check, and the component that carries it out is named statement-auditor.